**Claude Desktop: reorganizing with custom categories**

After Claude organizes a desktop in a Claude Desktop task, the default categories it chose can be replaced. The user continues the conversation, describes their own logic, and Claude restructures the folders to match. Organizing by client, by date or by project phase are all options. A single folder can be subdivided too, as in this follow-up: "Actually, split the Projects folder by language — Python projects in one folder, JavaScript in another, and everything else in misc."